**The stored-header placeholder in the Claude Desktop Admin API**

`[stored on server - enter a new value to replace]` is what each saved value reads as in every `headers` or `customHeaders` map of the Claude Desktop configuration, because the Admin API never returns header values. Writing the placeholder back keeps the stored value. The real value is required, or the write fails with `400`, in two cases: nothing is stored under that header name yet (a first write, or a renamed header or server), or the same write changes where the headers are sent, such as a new `baseUrl`.